Freeing lawyers to concentrate on strategy and client advocacy, by taking friction out of routine tasks while leaving their judgment in place, is how Anthropic's customer story characterizes one company's use of Claude. The company's CEO put it in terms of cutting the workload tied to some specific tasks so that lawyers can "review and research with precision, draft smarter, and collaborate seamlessly." Those words belong to Max Junestrand of Legora, a European legal technology company.